**Our hosts like to pull someone out of the audience and onto the panel mid-webinar, then send them back afterwards. We embed Zoom with the Meeting Web SDK. What should we listen for so our page notices those role changes?**

Two webinar-specific events cover these moves between roles. A Zoom webinar has three roles: host, panelist and attendee. `webinar-invite` fires when an attendee is invited to become a panelist, and `webinar-depromote` fires on demotion from panelist back to attendee. The Zoom plugin's Meeting SDK webinars reference registers both on the Web SDK `client`:

```javascript
client.on('webinar-invite', (payload) => {
  // Attendee invited to become panelist
});

client.on('webinar-depromote', (payload) => {
  // Demoted from panelist to attendee
});
```

Mind the spelling of the second name, which uses "depromote" even though the host's method is `demoteAttendee`.